**Does the Ruby SDK's SemVer promise cover RBI and RBS files?**

*I maintain our dependency policy. My understanding was that any change to a gem's type signatures forces a major version bump. Does the Anthropic Ruby SDK work that way?*

Not for improvements to its type definition files. The Anthropic Ruby SDK, published as the `anthropic` gem, follows SemVer (semantic versioning) conventions, and it classifies improvements to the `*.rbi` and `*.rbs` type definitions as non-breaking changes. Those files are non-runtime: the RBI definitions serve Sorbet, for instance, and the library has no dependency on `sorbet-runtime`.

For your policy, this means improved RBI or RBS definitions can arrive without a new major version. If type checking is part of your build, run it when you update the gem.